**Backslashes or forward slashes for paths inside an Agent Skill? And how do I know Claude can find my files?**

Forward slashes, always, even if you author on Windows. Write `reference/guide.md`, not `reference\guide.md`. Claude navigates a Skill directory like a filesystem, so the paths in your instructions matter. Unix-style paths work across all platforms, while Windows-style paths cause errors on Unix systems. To answer the second question, test with real requests and verify that Claude can navigate your directory structure. Watch which files it opens. If it fails to follow a reference to an important file, the link might need to be more explicit or more prominent.